The role-based access control (RBAC) groups that a new member of a Claude organization was actually placed in upon accepting an invite are reported by the Compliance API activity feed in `rbac_group_ids`, a list confirmed by the group service. A missing list has two possible explanations: the invite had no groups attached, or the row predates the recording of this data. The same record names the accepted invite by tagged ID in the optional `invite_id` field. Both fields belong to the `org_user_invite_accepted` activity from GET `/v1/compliance/activities`.